An open-source maintainer wants an alert when the repository's shared Claude Code settings change mid-session, but not each time he tweaks his personal preferences.

A `ConfigChange` hook, which Claude Code runs when a configuration file changes during a session, takes a matcher that filters on the configuration source:

- `user_settings`: `~/.claude/settings.json`
- `project_settings`: `.claude/settings.json`
- `local_settings`: `.claude/settings.local.json`
- `policy_settings`: `managed-settings.json` or a file in `managed-settings.d/`
- `skills`: a Markdown file in the user or project `.claude/skills/`, `.claude/commands/`, or `.claude/agents/` folder

He needs `project_settings`:

```json
{
  "hooks": {
    "ConfigChange": [
      {
        "matcher": "project_settings",
        "hooks": [
          { "type": "command", "command": "jq -c '{source, file_path}' >> ~/claude-config.log" }
        ]
      }
    ]
  }
}
```

To follow edits to command or agent files as well, he would use `skills`, since that value covers all three folders.